`new_messages`, the list of messages your Python code adds on a turn of a hand-managed message thread, needs editing after a refusal. (Message threads are a Claude Messages API beta, `message-threads-2026-08-12`, in which the API stores the conversation for a short time.) If the reply had `stop_reason == "refusal"`, leave those messages out of the next turn or rephrase them. One exception applies: a `tool_use` block that is still waiting for its answer must receive a `tool_result`, so that part can't simply be dropped.